**Fixing "This server's URL is missing or not a valid URL" in Claude Code**

The Claude Code error `This server's URL is missing or not a valid URL` has two possible fixes, depending on how the remote MCP server is configured. You can set the entry's `url` to the server's real endpoint, in the place where the server is configured. If the `url` uses a `${VAR}` reference, which names an environment variable, you can set that variable. After either change, run the OAuth sign-in again:

```bash
claude mcp login <name>
```